**Q: People keep asking why we're building what we're building. Which roadmap format in the roadmap-update skill helps with that, and how is it laid out?**

Quarterly Themes is the format that the roadmap-update skill, in Anthropic's Product Management plugin, describes as making that "why" easy to explain. The roadmap is organized around 2-3 themes per quarter. Each theme is a strategic area of investment, and the skill's examples are "Enterprise readiness", "Activation improvements" and "Platform extensibility". The specific planned initiatives are listed under each theme, and themes should map to company or team OKRs (Objectives and Key Results). The skill recommends this format when you need to show strategic alignment, and calls it good for planning meetings and executive communication.